**Five error variants named for archiving**

Five of the 14 errors that the Anthropic Terraform provider can show for a paused deployment's failed run have "archived" in their names. Those names mention a workspace, a vault, a memory store, an environment and an agent. As identifiers they read `workspace_archived_error`, `vault_archived_error`, `memory_store_archived_error`, `environment_archived_error` and `agent_archived_error`, and the `anthropic_beta_deployment` data source nests each of them under `paused_reason.error.error`.

```text
paused_reason.error.error
  workspace_archived_error
  vault_archived_error
  memory_store_archived_error
  environment_archived_error
  agent_archived_error
```